"Something is wrong with my project and I can't even say what kind of wrong," a new research associate tells her mentor. She wants to know where to begin.

The workflow in the Problem Inversion Strategies reference, part of the scientific-problem-selection skill in Anthropic's Bio-Research plugin, begins with exactly that diagnosis. It has four phases: identify the obstacle, select a strategy, apply the strategy, and evaluate alternatives.

Phase 1 asks for three entries. The type of obstacle is technical, biological, competitive or interpretive. The severity is run-of-mill, existential or end-stage. The description states what is blocking the work. If a rival group has just published similar results, for instance, the associate would record the type as competitive, judge the severity, describe the block, and move on to choosing a strategy.